**`/fork` and `/subtask` in Claude Code 2.1.212**

`/fork` took on a new meaning in Claude Code 2.1.212, released July 17, 2026. It copied the conversation into a new background session, which had its own row in `claude agents`, while the user kept working in the original. The earlier behavior of `/fork`, launching a subagent inside the current session, moved to a different command, `/subtask`.